**Q: I've never enabled streaming on my self-hosted Claude Managed Agents server, so I take it model replies come back non-streamed? And if they do stream, can I turn that off on any provider?**

Streaming isn't something you have to opt into on most setups. Replies stream in self-hosted Claude Managed Agents unless two conditions both hold: the server uses the `gateway` provider, and that provider's `streaming` setting (`inference.gateway.streaming`) is off. With the `gateway` provider, the setting is off by default for the `bedrock-invoke` and `vertex-raw-predict` formats.

On any other provider, your replies stream, and stopping that requires a move to `gateway`. Before switching, remove the settings that `gateway` doesn't accept, such as `inference.model_fallback`, because the server won't start with them in place.